Having allowed Claude to control her screen, an operations lead named Beatriz is puzzled that it rarely does. She asks about a Slack thread, and nothing on her desktop moves.

This is intended. In Claude Desktop's Code tab, computer use (screen control) is the broadest and slowest option, so Claude tries the most precise tool first:

1. A connector, if she has one for the service.
2. Bash, if the task is a shell command.
3. The Browser pane or Claude in Chrome, if the task is browser work and one is available.
4. The iOS Simulator pane, for running or testing an iOS app.

Only when none of these apply does Claude turn to computer use. Beatriz will see it with native apps, hardware control panels, and proprietary tools that lack an API.